**How do you "remove" a model or an effort level? A Claude API request can't run without a model.**

You set it back to whatever the baseline, your current setup, uses. In a measured latency search on an eval, each result goes through a check where kept changes come off one at a time. Any sweep setting that the result altered counts as a kept change: model, effort, thinking or fast mode. Suppose the result lowered effort and switched models. One test restores the baseline's effort and leaves the new model in place, and another restores the baseline's model and leaves the new effort. Caching gets no exemption either; it is removed once like the rest.